How long does it take before a first store assistant answers anything at all? An engineering manager at a small e-commerce platform has to decide whether a trial fits into a single afternoon. One data point comes from Wix, quoted in Anthropic's article "Building commerce agents with Claude," which launched a blueprint of reference shopping and merchant agents. Wix reported: "Our engineers had a working commerce agent taking prompts within fifteen minutes." It said the pilot showed the potential of combining Anthropic's AI capabilities with Wix's commerce platform and its deep expertise in commerce for SMB, meaning small and medium businesses. The fifteen minutes is Wix's own report from that pilot. Wix also called agents a natural next step in giving merchants powerful commerce capabilities without adding operational complexity.